Where does the `org:admin` access token go in a cURL request to the Claude Platform Admin API? For customer-owned storage setup on Google Cloud Storage, part of the Enterprise Frontier Safeguards beta, it travels as a bearer credential in a request header. You keep the token in an environment variable and let the shell expand it. The variable is `ANTHROPIC_AUTH_TOKEN`, and the header is `authorization: Bearer`. The token is short-lived, so replace the variable's value with a new token after a 401 error.

```bash
export ANTHROPIC_AUTH_TOKEN="<your org:admin access token>"
# add this option to each cURL request:
# -H "authorization: Bearer $ANTHROPIC_AUTH_TOKEN"
```